A tool-first skill, in Anthropic's "The Complete Guide to Building Skills for Claude", starts from access the user already has. The guide's example is "I have Notion MCP connected", meaning Claude can already call Notion's tools through an MCP connection. The skill's job is to teach Claude the optimal workflows and best practices for that tool. As the guide puts it: "Users have access; the skill provides expertise." The opposite framing is the problem-first skill.